**Known drift patterns in Zoom Contact Center material**

"Known Drift Patterns" is a list of four recurring inconsistencies in the Contact Center versioning reference of the partner-built Zoom plugin, in Anthropic's knowledge-work-plugins GitHub repository. The first is API shape drift between docs and generated references. The second is legacy snippets that show old method signatures. The third is differences in event naming or style between product surfaces. The fourth is deprecated callbacks that are preserved for backward compatibility but replaced in newer signatures.